**Template: the round proposal for a Claude cost-reduction search**

Fill in this form before each round of an eval-driven search for a cheaper configuration of a Claude-powered app. A cell is one configuration that the round will run.

```
Lever moved this round:
Cells excluded on paper:
Per cell:
  score: point estimate / 80% interval
  cost:  point estimate / 80% interval
Falsifiers: if X happens, the lever is dead
Last round: outcomes vs intervals
Split used for selection:
Registered confirm runs:
```

*Cells excluded on paper.* Work through the rate card first. Simple arithmetic can eliminate whole configurations, and an eliminated configuration needs zero eval runs.

*Per cell.* Both lines are required for every cell. A proposal that forecasts score and omits cost is incomplete.

*Falsifiers.* Name the outcome that would end the lever, and report it plainly if it occurs.

*Last round.* Compare what happened with what was forecast. Where outcomes fell outside their intervals, move the new intervals and widen them. One measured search shows the value of this line: its two round-2 cells both landed slightly below the forecast range, the optimizer said so and re-centered, and the falsifier registered for round 3 cleanly caught a prompt lever that yielded no win.

*Split used for selection.* Whichever split decides the round's winner is a selection set. A "test" label does not make it a holdout.

*Registered confirm runs.* These are declared in advance and supply the headline number. Plan for that number to be lower than the training scores suggested, since shrinkage from train to holdout is expected.